Remote MCP (Model Context Protocol) servers often expose multiple tools with varying capabilities, and a user may want Claude to use only some of them. Restricting Claude to explicitly authorized actions is done per server: go to Settings, open "Connectors", and click the server in question. Individual tools can be turned on or off there, alongside usage limits and other security parameters. These controls are the connector's tool permissions.